**Q: My app gets all kinds of requests, and one prompt can't handle them well. Is there a standard pattern for this when building with Claude?**

Yes, it's called a routing workflow. The application first categorizes the user's input, then directs that input to a processing pipeline specialized for its category. The pattern exists because different types of user requests often need different approaches.

In a social media tool that writes video scripts, for example, Claude would first decide what kind of content the user's topic calls for. The topic then goes to the pipeline built for that kind of content, which produces the script. The single prompt that tried to cover everything is replaced by one classification step and several focused pipelines.